**Q: Beyond users joining and chat, can my page react to things like virtual backgrounds or picture-in-picture in an embedded Zoom meeting? I assumed there were events for those.**

Your assumption holds. The Zoom Meeting SDK Web Client View delivers them through the same `ZoomMtg.inMeetingServiceListener` call used for its other events. The Zoom plugin for Claude, in Anthropic's knowledge-work-plugins repository, documents five: `onJoinSpeed` for join metrics, `onVbStatusChange` for virtual background status, `onFocusModeStatusChange` for focus mode, `onPictureInPicture` for picture-in-picture (PiP) status, and `onClaimStatus` for the status of a host claim. Each callback receives a `data` argument.

```javascript
ZoomMtg.inMeetingServiceListener('onVbStatusChange', (data) => {
  console.log('Virtual background status:', data);
});

ZoomMtg.inMeetingServiceListener('onPictureInPicture', (data) => {
  console.log('PiP status:', data);
});
```